A developer at a stock-photo marketplace plans to drop the agents' public keys into a subfolder of the marketing site, at `https://www.example.com/keys/`. The marketing team may also rename that domain next year.

That address fails three of the rules for an issuer URL. In agent identity on self-hosted Claude Managed Agents, the server signs tokens that name agents, and receivers (MCP servers or gateways) fetch the public keys from the issuer URL. Use an `https://` URL with no path and no trailing slash, on a hostname that you can keep, such as `https://agents.example.com`. Serve the exported `issuer-files` directory at the root of that hostname with the content type `application/json`. A static web host is enough. The Managed Agents server's own address won't do, because the server doesn't serve the keys at the paths that receivers fetch.